**Q: I've been finding legal skills for Claude that other people wrote. Does Claude for Legal have some way to browse and install those with a bit of vetting?**

That is the job of the `legal-builder-hub` plugin in Anthropic's Claude for Legal repository (anthropics/claude-for-legal). It handles discovery and installation of community skills and puts a trust layer around both. The layer includes watched registries, SHA-pinned updates, and a mandatory trust check that runs before anything lands in your environment. It also includes a QA framework, which you trigger with a slash command:

```
/legal-builder-hub:skills-qa
```